Watching over a developer's shoulder, an administrator sees Claude type a command into a visible PowerShell window after the developer clicked approve. He wants to know whether that command was contained, and how to stop it happening.

These are Claude's terminal tools in Claude Desktop on Claude for Government. They enter commands into the Code tab's terminal, which is the user's own shell (PowerShell on Windows). Such commands run as the user with no sandbox around them, and by default the app requests approval for each one. To remove the tools, an administrator turns them off with the **Terminal panel tools** card on the Config page. On macOS and Linux, Claude Desktop 4.23118.0 or later provides these tools in local sessions only when neither **Allowed network hosts** nor **Allowed workspace folders** restricts access.